Three engineers share a repository for a hotel concierge chatbot written in TypeScript. Each of them pastes a personal key into the file that sets up Claude, then tries to remember to remove it before committing.

The Claude API TypeScript SDK makes that habit unnecessary. When the client is constructed with no arguments, it resolves credentials from the environment:

```typescript
import Anthropic from "@anthropic-ai/sdk";

const client = new Anthropic();
```

The credentials can come from the `ANTHROPIC_API_KEY` environment variable, from the `ANTHROPIC_AUTH_TOKEN` environment variable, or from a profile created by running `ant auth login`. Each engineer sets up one of these on their own machine, and the shared code stays identical for everyone. The no-argument `new Anthropic()` form is the preferred one for local development, and a key should not be hardcoded.